During a brief outage of the company login service, a whole sales floor was asked to sign in again by their assistant app. Amara, the on-call engineer, traced it to the Model Context Protocol (MCP) server, which treats any failed token check as a bad token.

Her server uses token introspection: it calls the authorization server's introspection endpoint to validate opaque tokens. When that endpoint can't be reached or returns an error, the MCP server should answer the client with a `5xx` status. A `401` is the wrong reply, because it makes the client sign the user in again.

One case is easy to pass along by mistake. The introspection endpoint itself may return a `401`, which means the authorization server rejected the MCP server's own credentials. Amara's server should answer the client with a `5xx` then too.